After prototyping a grant-writing assistant on the Messages API, a nonprofit's developer rebuilds it on Managed Agents. The prototype let a fast model seek guidance from a stronger one at most twice per turn, and he goes looking for the same setup.

Both products offer the advisor tool (beta, header `advisor-tool-2026-03-01`), in which an executor model consults a higher-intelligence advisor model, but each enables it differently. His Messages API prototype listed it in the request's `tools` array:

```python
{
    "type": "advisor_20260301",
    "name": "advisor",
    "model": "claude-opus-5-6",
    "max_uses": 2,
}
```

There, `max_uses` caps advisor calls per turn and `max_tokens` caps the advisor's output per call. In Managed Agents he instead sets `advisor` in the agent's `multiagent` block. That route has no `max_uses` option and no `max_tokens` option, so his two-call cap has no counterpart to carry over.